A live mount and a synced copy are the two forms a memory store takes inside a Claude Managed Agents sandbox. With `config.type: "cloud"`, Anthropic provides a live FUSE filesystem. With `config.type: "self_hosted"`, the files are a working copy that gets downloaded and then synced, an option that Claude Platform on AWS and Claude Models on Google Cloud (Anthropic managed) lack. The component doing that work is the Python, TypeScript or Go SDK worker, `EnvironmentWorker`, including its `handle_item()` / `handleItem()` / `HandleItem()` method.